Manual extended thinking budgets and assistant prefill were both unsupported on Claude Fable 5 and Claude Mythos 5 at their launch on June 9, 2026. Each one caused the request to return a 400 error. A manual budget is the form of extended thinking written like this:

```
thinking: {type: "enabled", budget_tokens: N}
```

On these two models, adaptive thinking was the only thinking mode available.